Ten minutes ago, an IT administrator at a publishing house switched off the Claude feature that shows who is viewing a shared artifact. An editor now writes that she can still see her colleagues in the tab she has had open since morning. Nothing is broken.

The feature is Artifact presence, set in Organization settings > Artifacts on Claude Team and Enterprise plans, and it displays who else in the organization has an artifact open along with live activity. Turning it off takes effect on two timelines. New page loads reflect the change right away. Tabs that were already open pick it up within an hour. The editor's tab is in the second group, so the administrator can simply let that hour pass.